**How do I write Claude Code managed settings for a single RBAC group from Go?**

Call `Set` on the beta service `client.Beta.Organization.ClaudeCode.ManagedSettings.RBACGroups` in the Anthropic Go SDK. It takes a context, the ID of the RBAC (role-based access control) group as a string, and a value of type `anthropic.BetaOrganizationClaudeCodeManagedSettingRBACGroupSetParams`.

```go
var params anthropic.BetaOrganizationClaudeCodeManagedSettingRBACGroupSetParams
// fill in params here

settings, err := client.Beta.Organization.ClaudeCode.ManagedSettings.RBACGroups.Set(ctx, rbacGroupID, params)
```

The SDK sends POST /v1/organizations/claude_code/managed_settings/rbac_groups/{rbac_group_id}, with `rbacGroupID` filling the last path segment. The two return values are an `*anthropic.BetaClaudeCodeRBACGroupManagedSettings` and an `error`. That result type is the same one that `RBACGroups.Get` returns when you read the group's settings back.